Turning a written flow and a component library into a clickable HTML build with navigation wired up is the job that one ready-made Claude Cowork skill is structured for. That skill, which also generates developer handoff specs from a design, is `/design-handoff`, and it comes with the Design plugin. Nobody is blocked without it: if plugins are under an admin's control and Design has not been made available, a plain prompt requesting the prototype still does the work.